Ninety days is the window within which an expiring vendor agreement should receive prominent attention in a status report. Expired agreements matter too, since obligations such as confidentiality or indemnification may survive them, and those that may carry such obligations are to be flagged. Claude receives both instructions from vendor-check, a skill in Anthropic's Legal Productivity Plugin.